# Rollout note: adding a repository to PR Steward and its effect on auto-fix

This note is for a team that is adopting PR Steward, the Claude Code feature that watches GitHub pull requests, while some developers already use auto-fix in Claude Code cloud sessions.

**Turning the feature on isn't the last step.** The **Claude Ship** admin page can show **PR Steward is on but not watching any repositories yet.** The answer to that message is to turn on PR Steward for a repository.

**The repository must be in the list.** If you click **Add** on the Claude Ship page and can't find the repository, the fix is on another page. Open **Organization settings > Git providers** (https://claude.ai/admin-settings/source-control), install the Claude GitHub App (https://github.com/apps/claude) on the GitHub organization, and include that repository.

**Developers lose the Auto-fix toggle there.** Once PR Steward works on a developer's pull requests in a repository, that developer finds the **Auto-fix** toggle on a cloud session unavailable. Tell the team ahead of time so that nobody reports it as a bug.

**Each person can opt out.** A developer who prefers auto-fix in that repository turns PR Steward off for themselves by setting their own PR Steward option to **Off**. Two limits apply:

- The option spans all repositories. Someone who sets it to regain auto-fix in one repository also turns PR Steward off for their later pull requests everywhere else.
- A pull request that PR Steward is already watching needs an extra step, which is stopping PR Steward on that pull request.

A developer whose option is **Off** can still start PR Steward on their own pull request by commenting `@claude steward`. A teammate who wants it there asks the author to post that comment.